"Start (host)" is the flow in the Zoom plugin's macOS Join/Start Pattern for a Zoom Meeting SDK app whose user starts a meeting as its host. In its first step the backend provides two things: the host's `ZAK` token and a role-aware signature. In its second step the start flow executes with the host token. The pattern is an example in the Meeting SDK skill of the Zoom plugin, found in Anthropic's knowledge-work-plugins GitHub repository.